# Troubleshooting rejected session requests in Claude Managed Agents (beta)

**A new budget cap isn't accepted.** A budget caps a session's list cost through `max_list_cost`. Compare the new value with what the session has consumed so far, because the cap has to be strictly above that figure. Check the unit as well: amounts are cents, and "500" is $5. Lowering the cap is allowed as long as it stays above the consumed list cost.

**A non-null `budget` isn't accepted at all.** The session may have no budget at present. If it was created without one, or its budget was removed, none can be added.

**`GET /v1/sessions` returns 400 on a later page.** The opaque `page` cursor records the sort `order` of the request that issued it, and sending it with another `order` fails. Changing a `created_at` filter so that the cursor's position falls outside it also fails. You can safely change `limit` and the remaining filters.

**Archive or delete fails on a `running` session.** Neither operation works while the agent is executing. Send a `user.interrupt` event by itself, then wait for the `idle` status.

**Archive or delete returns 400 on an `idle` session.** Look for an open workflow run, since a run can stay open while its session is `idle`. With a run open, either call might return 400 or might succeed. A successful archive ends the run. After a successful delete, no `workflow_run` event reports that the session's runs ended. To avoid these outcomes, send a `user.message` asking the agent to stop its runs, or wait for each run to end, and retry once the session is `idle`.